**Summary evaluation**

Summary evaluation, the job of judging how good a generated summary is, is described as hard work in the Claude Cookbook guide "Summarization with Claude". The guide gives two reasons. A single document can be summarized in many ways, and different summaries may be equally valid. In addition, the aspects of a summary that count most shift with the use case, so one quality may be central in one setting and minor in another.